"All models" is the model support entry for agent configurations in Claude Managed Agents, meaning the reusable, versioned agent definitions handled by the Managed Agents API. A single entry covers four platforms: the Claude API, Amazon Bedrock, Claude Platform on AWS, and Claude Models on Google Cloud (Anthropic managed). The status paired with it is Beta, and it is the same on each platform. Some details of agent setup differ on Amazon Bedrock.